**Sandbox chart is reinstalled on GKE and healthy. Am I done, or is there cleanup? I'm fairly new to this stack.**

Two tasks remain for self-hosted Claude Managed Agents. First, update the owner references, which is step 6 of the `v1beta1` move. That loop changes references from `agents.x-k8s.io/v1alpha1` to `agents.x-k8s.io/v1beta1`, so deleted sandboxes don't leave volumes and Secrets behind.

Second, look for orphaned volumes. Any sandbox deleted before that update left its volume in place. List both resources and compare them:

```bash
kubectl -n cma get pvc
kubectl -n cma get sandboxes
```

Volumes are named `workspace-<sandbox-name>`. Delete one only if its sandbox is absent from the second list, and leave all other volumes alone. Be careful here: deleting a volume destroys its files permanently.